Webhook events in the Claude API (beta) concern eleven kinds of resources: sessions, vaults, vault credentials, agents, deployments, deployment runs, environments, memory stores, user profiles, external keys and External Storage. All of them use one envelope, `BetaWebhookEvent`, and the resource-specific fields sit in its `data` field. A handler determines the shape of `data` from the `type` string inside it, which is different for each member. The union of these shapes is named `BetaWebhookEventData`.

```json
{
  "type": "event",
  "id": "<unique event ID>",
  "created_at": "<RFC 3339 timestamp>",
  "data": {
    "type": "agent.created",
    "agent_id": "<agent ID>",
    "organization_id": "<organization ID>",
    "workspace_id": "<workspace ID>",
    "id": "<agent ID, deprecated field>"
  }
}
```